**Q: Shopify orders load but payouts fail. Why, and what happens to the forecast?**

The cash-flow-snapshot skill in Anthropic's small-business plugin warns that Shopify payouts may not be readable. The Shopify connector's scopes exclude Shopify Payments, so payout reads fail while order reads succeed.

When that happens, Claude is told to ask the owner for the payout schedule (daily, weekly, the lag in days) and to model from that answer. It must also say in the Sources line, the list of what the forecast was built from, that the timing came from the owner. The skill forbids guessing the settlement lag, the gap between order and payout: Claude is never to infer it from order dates or from another store's norm.